Eleven tools become available when Claude is connected to a ClickFunnels account. Three carry "workspace" in their names: `current_workspace`, `list_workspaces` and `switch_workspace`. Two end in "action": `read_action` and `take_action`. The other six are `create`, `update`, `destroy`, `fetch`, `list` and `describe_category`. Together they make up the tool set of the ClickFunnels connector in the Claude marketplace.